Buying additional seats on a legacy seat-based Claude Enterprise plan takes an Owner or a Primary Owner; an Admin cannot do it. Switching an existing member to a different seat type is open to Admins and every role above them. Administrators who want to give users Claude Code start in the admin console by opening Organization settings > Members.